# Design note: making memory useful when context gets rewritten

An agent on the Claude API that uses compaction will see its earlier turns replaced by a summary, and obscure specifics may be lost. The memory tool offers a place outside the context window, the `/memories` directory, but it is only as good as what the agent chose to save. The combined demo in the Claude Cookbook (March 20, 2026) handled this in two places.

**The task prompt set the saving schedule.** It told the research agent to work in two batches, to record a note after each batch before moving on, and to save a comparative summary to `/memories` so that future sessions could build on it.

**The clearing config protected memory calls.** Tool-result clearing, the beta edit that drops old tool outputs, was also active. Its `clear_tool_uses_20250919` edit included `"exclude_tools": ["memory"]`, which keeps memory reads and writes from being cleared. Omitting it risks an agent that loses track of what it just saved.

In that run the agent used three memory commands:

| Command | Target |
|---|---|
| `view` | `/memories`, then `/memories/batch1_notes.md` |
| `create` | `batch1_notes.md`, `batch2_notes.md`, `comparative_summary.md` |
| `str_replace` | `comparative_summary.md` |

The order of the calls shows the effect. The agent checked `/memories` before anything else and wrote `/memories/batch1_notes.md` once the first batch was read. Compaction came after the second batch. Immediately afterward the agent viewed the batch 1 file again and recovered roughly 2,370 tokens of notes that it had written before the summary replaced those turns.